A backup system for the Claude API's text editor tool (`str_replace_based_edit_tool`) makes copies of files before Claude is allowed to edit them. The tool is client-side, so the backup logic is something you implement in your own application. It matters most for important or production code. Store the copies in a backup directory that lies outside the directories Claude can edit.